**What does each share object look like? I need to write a parser.**

In the Claude Plugins API (Claude Enterprise only), List Plugin Shares returns a `data` array of `BetaPluginShare` objects with four fields: `type` (always `plugin_share`), `granted_at`, `plugin_id` and `target`.

```json
{
  "granted_at": "2026-03-14T09:26:53.589793Z",
  "plugin_id": "plugin_01JyHfbRkZvD1gW7oTqXc3Ne",
  "target": {
    "type": "organization"
  },
  "type": "plugin_share"
}
```

Branch your parser on the `type` inside `target`, since its shape varies. The value `organization` means every member and has no further field. With `rbac_group`, the target also carries `rbac_group_id`, the RBAC Group's ID. With `organization_member`, it carries `user_id`, the User ID of the one member who received the share.